**`<xdr:sp ` and `xl/slicers/`: checks before saving an upload**

`<xdr:sp ` (including the trailing space) and `xl/slicers/` are what Anthropic's xlsx skill tells Claude to look for before saving an uploaded workbook with openpyxl. The first is a string to search for under `xl/drawings/`; the second is a part that may exist inside the file. The check matters because an openpyxl save drops text boxes, shapes and slicers. If either turns up, Claude is to tell the user or edit the sheet XML directly.